**Zoom bot that creates meetings for users: which OAuth type?**

Server-to-Server OAuth, with a scope such as `meeting:write:admin`. That is the recommendation in the OAuth scopes reference of the Zoom plugin, the partner-built Claude plugin in the anthropics/knowledge-work-plugins repository.

The reference gives the same answer for a second use case, backend automation with no user login, and uses the same example scope for it. Server-to-Server (S2S) OAuth works with admin-level scopes and doesn't require a user to sign in. In the scope name, `meeting:write` is the permission to create, update and delete meetings, and the `:admin` suffix applies it to all users in the Zoom account.